A transcript too long for a judge model's window gets cut from the beginning, which keeps the graded turn intact, and the cut is noted on the outcome. What the judge sees is quoted material that includes tool results and component payloads. Each dimension (whether the budget was respected, whether availability was invented, whether the trade-off was stated) gets its own call, answered as structured output holding a verdict plus a reason. The commerce-evals skill in anthropics/commerce-agents scores the `rubric` key this way.